A developer at a freight-tracking company maintains the pipeline that sends logs to the security team's monitoring system. He has been asked to bring in changes from the claude.ai page that compares Claude settings with Anthropic's recommendations, and he is sketching a new collector.

He may not need one. That page is Security posture, and the Compliance API lets security tools read two things from it: the changes that the page records and the current results. The changes appear as activities in the Compliance API's Activity Feed. If his security information and event management (SIEM) system already ingests the whole Activity Feed, those changes are already arriving.

Current results come from a separate endpoint. Both depend on his organization being on Claude Enterprise, having Security posture available, and having the Compliance API enabled on its parent organization.